The Amazon S3 setup files for an Enterprise Frontier Safeguards (EFS) customer-held bucket come in two forms, a CloudFormation template and a Terraform file, covering seven roles. Anthropic's documentation publishes copies of both. Those copies show the full policy of each role, and they exist for review only, not for running.